Reviewers who want a change to contain only what was asked for can find that Claude Sonnet 5.5 has also included tests, docs, or supporting files. The model can be told to suggest such extras at the end instead of making them. Fewer additions and smaller overall changes result at `xhigh` and `max` effort from adding just this scope paragraph to the system prompt:

```text
When the work the user asked for is done and checked, stop and report. Don't add features, tests, files, docs, or refactors that weren't asked for. If you think one would help, mention it at the end instead of doing it.
```